A university research programmer, Tomás, used a tablet to check on Claude Code runs during one field season and then left it in a drawer. Months later he looks for it among his approved devices and finds it gone, though he never removed it.

That is how Trusted Devices works for Claude Code Remote Control. Each browser, phone, or desktop app enrolls its own credential, and those credentials expire on their own if they are not renewed. A device that goes unused therefore drops off the **Trusted devices** list at claude.ai/settings/account automatically.

If Tomás wants to use the tablet again, it can re-enroll; on first use he might be prompted to sign in again, and that sign-in enrolls the device. To cut off a device right away, without waiting for expiry, he removes it from the list, which revokes its credential immediately.